**Q: If I remove an authorization server from Claude Tag, does that cut off access instantly and revoke the tokens it issued?**

Neither, quite. On the **Federated agent access** page, click **Remove** in the server's row of the **Authorization servers** table, then **Remove server** in the confirmation. Claude stops using the connection within about a minute, in threads already running as well as new ones, and the connection is taken out of its bundle. Agent Proxy discards the access token it held along with the connection. Removal doesn't revoke anything on your side, though: an access token your server already issued remains valid with that server until it expires. If you plan to reconnect the server, collect its values and check its bundle first, since the console doesn't show some values.